**Recipe: a fast product-review tagger with low effort**

**Use when** the job is simple and speed matters, as in labeling reviews positive, negative or mixed. For tasks like that, the `low` level of Claude's effort parameter can bring response times and costs down significantly.

**Setup.** No activation step exists, since effort is always on. In the Claude Messages API the level travels in `output_config.effort`, shown here with the Python SDK and Claude Sonnet 5.5:

```python
client = anthropic.Anthropic()

response = client.messages.create(
    model="claude-sonnet-5-5",
    max_tokens=4096,
    messages=[
        {
            "role": "user",
            "content": "Label as positive, negative or mixed: 'Great sound, but the strap broke.'",
        }
    ],
    output_config={"effort": "low"},
)

for block in response.content:
    if block.type == "text":
        print(block.text)
```

**Variation.** If the tagger is built with Managed Agents, effort is equally always on, but the value belongs on the agent's model object as `effort`, or in a session's model override.

**Before serving traffic.** Collect real reviews with known labels and compare results at `low` against a higher level. How much a level changes the outcome varies from one task type to another, which makes your own data the deciding evidence. Keep the level written out in the request even if it matches a default, because defaults differ by model and the best starting point follows from the model and workload together.

**Availability.** Only select models offer effort, so confirm support when changing models. The feature is eligible for HIPAA readiness and for zero data retention, with restrictions on the latter for Covered Models.